# Troubleshooting: Claude Tag is not using HubSpot

**Symptom.** An admin added the HubSpot connector to Claude Tag, but Claude does not bring pipeline, deal, or contact data into a conversation.

**Check the channel.** Claude reads HubSpot data in channels where the connector is on. Confirm that the channel you are testing in is one of them.

**Check that the connector is live.** Start a new thread in such a channel and send:

```text
@Claude what can you access from this channel?
```

Claude answers with a list of what it can reach. HubSpot shows up in that list once the connector is live.

**Check the age of the thread.** A thread started after the connector went live picks it up with no extra step. An existing thread works differently: there you have to ask Claude to use the service by name. A message such as "@Claude use HubSpot to look up this contact" names the service, while "@Claude look up this contact" does not.

**Check for the HubSpot plugin.** The connector is meant to be paired with the HubSpot plugin from Anthropic's plugin marketplace, which is how Claude knows how to call HubSpot's API. There are two ways for the plugin to be added:

- The connect form for HubSpot offered a box to include the plugin, and the admin left that box selected.
- The admin added the plugin on the **Skills and plugins** tab of the Claude Tag admin settings, which is the route to take when the form made no such offer.

If neither happened, add the plugin on the **Skills and plugins** tab.